**Q: After rotating a secret, I always restart the self-hosted Agent Proxy. A coworker says it's never needed. Who's right?**

Neither of you, because it depends on the value's source, which the secrets file entry names in `material`:

* **`file:` value**: the proxy picks up the new value without a restart.
* **`env:` value, or a changed secrets file**: restart the proxy.
* **Cloud secret manager value**: wait 5 minutes.

Kubernetes adds a catch for `file:` values. The file in the pod changes after a delay, which can pass a minute. Before you revoke the old token, check the file's time by running this in the proxy's container (shown for an entry named `example-api-token`):

```bash
ls -lL /etc/agent-proxy-secrets/example-api-token
```